**Q: We brought our own CA for our MCP tunnel on Docker Compose (Claude Enterprise). Does that exempt us from scheduling `renew-cert`?**

No. The only exemption is for deployments that use the **Your own server certificate** option, where you issue and renew the certificate yourself. With **Your own CA** or **Setup token**, you schedule the renewal command for the proxy's 90-day server certificate:

```bash
cd /path/to/mcp-tunnel && docker compose run --rm -T setup renew-cert --output=dir:/data --renew-before=720h
```

Put in your deployment directory's path and run it once as a test. Then schedule it to run daily, for example with cron, as a user with access to Docker. Set up an alert for when the command fails. The command renews the certificate when 30 days or less remain.